# A conversation about the "Who can link" setting

Two engineers are discussing a dashboard that uses Sign in with Claude, which is in beta.

**Mira:** Our OAuth app says **Active**, and we never submitted it. Is that a bug?

**Tomas:** No. I picked our organization under **Who can link** on the **Settings** tab and saved. An app for members of our Claude Console organization skips review. **Active** here means members only, and outsiders can't get in.

**Mira:** A partner firm wants access next month. Can we flip it?

**Tomas:** Carefully. Opening it up can lock our own members out until Anthropic approves the app. The option we get depends on its history. **Any Claude user** is offered if Anthropic has approved the app, and it requires the homepage to be on a proven domain, one we've shown we control.

**Mira:** We've never been approved.

**Tomas:** Then our choice is **Test users only**, followed by publishing the app for review. Only the people on the test list can sign in until approval.

**Mira:** So who keeps working in the meantime?

**Tomas:** Up to 10 members, and we should add them before saving the switch. On the **Settings** tab, find **Test users**, enter each person's Claude account email address, click **Add**, and then click **Save changes**. Being a colleague isn't enough without an entry on the list.

**Mira:** I'll pick the ten who use the dashboard daily, and we'll warn the rest.